Clarity & Mental Model is the first of four criteria that the Claude Academy lesson "Discernment for user experience" applies to an AI-built interface. It asks whether the output uses language and patterns that its intended user would recognize. In the clinic app exercise of the "AI Fluency for Builders" course, that user is a clinic admin, so the question reads: "Does the output use language and patterns a clinic admin would recognize?"